An assistant principal wants lesson plans that teachers can read during a short planning period, and she asks how long the teacher-facing document runs and what gets cut when it grows.

In Anthropic's `k12-lesson-differentiation` skill, the social studies teacher plan (`id: teacher_plan`) is capped at 3 pages. The reference translates that cap into a length budget of about 1,200 rendered words.

It also gives Claude an order for trimming. The tier sections and the overview are tightened first, before anything in the closers is touched. The closers are Flexible Grouping, Why this works and Next Steps. Two items are protected outright: "Why this works (1)" and "Why this works (2)" are required and cannot be dropped to meet the length budget, so tier section prose is cut first. A plan that reaches 3 pages by deleting either item has not followed the rule.